The entry below, placed in the `skills` array of a Claude Managed Agents (beta) agent, attaches Anthropic's pre-built Excel skill at its latest version.

```json
{"type": "anthropic", "skill_id": "xlsx"}
```

It has no `version` field, which is allowed because the field is optional and falls back to `latest`. Adding `version` with a specific version pins the skill instead. That choice is open for Anthropic's pre-built skills and for custom skills alike.